A developer building a desktop research assistant has hard-coded the addresses of the documents that a Model Context Protocol (MCP) server offers, and the list goes stale whenever the server gains new material.

Those documents are MCP resources, and a client can ask the server what is available. In the MCP 2026-07-28 specification, discovery is done with a `resources/list` request:

```json
{
  "jsonrpc": "2.0",
  "id": 1,
  "method": "resources/list",
  "params": {
    "cursor": "optional-cursor-value"
  }
}
```

The operation supports pagination, so a long catalogue can arrive in pages, and the `cursor` value is optional. It also supports caching. The sample leaves out the `_meta` request metadata for brevity; a real request MUST include the required `_meta` fields.